**Worked example: one day of `incident-investigate`**

`incident-investigate` is a skill in the claude-tag-oncall plugin for @Claude in Slack, from Anthropic's claude-tag-plugins repository. This hypothetical day in a team's monitoring channel, the standing channel where its alerts land, shows the different ways work reaches the skill.

*A post appears and nobody asks about it.* Claude first judges whether the post is an alert or ordinary chat. If it is an alert, the skill does the first pass by default.

*The same alert repeats, and another one flaps.* The skill is the standing sorting layer for the feed and uses a signal-vs-noise ladder. The repeats are folded into one thread, as twins and storms would be. The flapping alert is flagged once, which is also how a stale alert is treated, and Claude neither acks nor clears it. Chatter is silenced. A bad alert rule can get a drafted fix, and alerts left without a reply can be covered by an optional scheduled review.

*An engineer posts a one-line ask.* Either a one-line ask or an alert thread can start an investigation. Claude restates the symptom and checks what changed, where errors concentrate and the paging history, all in parallel. It proposes a fix, carries it out once the engineer confirms, and verifies before/after.

*A colleague reports a customer's problem.* This follows the ticket path. Claude finds the root cause from that customer's own failing case and explains it to the reporter in plain language. It drafts the customer reply and the fix for a person to send, then follows up to closure. If the ticket stays unresolved, it is escalated into the open items of the rotation handoff.